**Q: I'm new to the MCP Python SDK and can't work out where the auth classes live. Which imports does a server that checks access tokens need?**

A Model Context Protocol (MCP) server that validates access tokens pulls four names from three modules of the Python SDK:

```python
from mcp.server import MCPServer
from mcp.server.auth.provider import AccessToken, TokenVerifier
from mcp.server.auth.settings import AuthSettings
```

`MCPServer` is the server itself. `TokenVerifier` is the class you subclass to check a token, and `AccessToken` is what your check returns when the token is good; both come from `mcp.server.auth.provider`. `AuthSettings`, from `mcp.server.auth.settings`, holds values such as the issuer URL, the server's own URL and the required scopes. The MCP authorization guide's example uses these imports with `mcp>=2.2`.